# Print the fragments or accumulate them?

A client previewing a subagent in a multiagent Claude Managed Agents session (beta) can handle `event_delta` events, the incremental text fragments, in two ways.

**Direct printing** suits an append-only display such as a terminal. This Python SDK code selects a child thread and writes each fragment as it arrives:

```python
child_thread = next(
    thread
    for thread in client.beta.sessions.threads.list(session.id)
    if thread.parent_thread_id is not None
)

with client.beta.sessions.threads.events.stream(
    child_thread.id,
    session_id=session.id,
    event_deltas=["agent.message"],
) as stream:
    for event in stream:
        match event.type:
            case "event_delta":
                print(event.delta.content.text, end="")
            case "agent.message":
                print()
                for block in event.content:
                    if block.type == "text":
                        print(block.text, end="")
                print()
            case "session.thread_status_idle":
                break
```

The `agent.message` branch is needed even though the text was just printed. Under load the server might shed deltas, leaving only a prefix on screen, whereas the buffered `agent.message` arrives complete and is the record.

**Accumulating** suits a display that redraws a message and later swaps in the final content. The accumulate-and-reconcile pattern collects fragments per event and content block, then discards them when the buffered event arrives. It works on a thread stream exactly as on the session-level stream: `event_start` and `event_delta` have one shape on both, and `event_deltas[]` takes `agent.message` or `agent.thinking` on both.

The effort depends on the language:

| SDK | Tracks block `index` | Keys the preview by event `id` |
| --- | --- | --- |
| Go, C# | Helper (`Index`) | Helper (`ID`) |
| Java, Ruby | Helper | Helper |
| Python, TypeScript, PHP | Helper | Your own map |

An application that accumulates text from several subagents runs one accumulator instance per stream connection.